**Measuring AI PR review in the AI-native SDLC playbook**

Anthropic's AI-native SDLC playbook (Louis Claxton, August 21, 2026) names indicators for judging its play on AI pull request review. There are two leading indicators. The first is time to first review, which the playbook says should fall to minutes. The second is the share of review comments resolved without a human touching the branch. The lagging indicator compares defects and vulnerabilities caught before merge with those that escape to production, drawing on the PR history and the incident tracker.